**Which Claude API features a HIPAA-ready organization cannot reach**

Some Claude API features are blocked outright once an API organization is HIPAA-ready, meaning that it operates under Anthropic's Business Associate Agreement (BAA). A developer planning an integration on such an organization has to design without them, since they are both uncovered by the BAA and inaccessible. The blocked group has five members: Web Fetch, Code Execution, the Batch API, and two beta APIs, the Skills API and the Files API.